**The next call may depend on your current answer**

A reviewer wants to see all of an agent's pending actions together and approve them in one sitting, so the client queues its decisions. The rest of the actions may not show up, because the Claude Managed Agents (beta) server can withhold a tool call until earlier ones get their answers. Sending each decision or result individually, with no wait for further calls, is the pattern that sessions with async tools require.